**Our CI image is minimal and I'd like to avoid adding `jq`. If a job calls Claude through the `ant` CLI, how do I trim the response down?**

Leave `jq` out. `ant`, Anthropic's command-line tool for the Claude API, has response filtering built in: a `--transform` query extracts fields from the API response, so no separate tool is required for that step.

This helps because a call such as `ant messages create` returns the full API object, with `id`, `model`, `content`, `stop_reason`, `usage` and more. When the job needs only part of that object, `--transform` selects it within the same command. `ant` also provides output formatting, in addition to the filtering.